The `ttl` (time to live) of a Claude prompt cache entry sets how long the entry lasts, and it does not make the cache faster or slower. With respect to latency, the default 5-minute cache and the 1-hour cache selected by `"ttl": "1h"` behave the same. With either one, long documents generally show improved time-to-first-token, which is the wait before the first output token arrives from the Claude API.